A wine importer's sourcing agent looks up producers through server tools, the tools that run on the Claude API's side instead of in the importer's code. After a refusal, the agent makes a fallback credit retry, which carries a credit token. On the days when the API rejects that token, the error handler starts the whole job from the top, and the developer suspects that lookups are being repeated.

Claude Platform covers this case in the example "Recovering from a rejected fallback credit retry". Its recovery is a descent: once the API has rejected the credit token, the code steps down through simpler retries, one after another. It does so without running server tools twice, which is the importer's exact worry. The developer can replace the restart with that step-down sequence and check each step against the rule that no server tool runs a second time.